A developer maintaining a trivia app on Claude Opus 4.5 builds the opening of each answer in code, writing `"The answer is "` so that the model fills in the rest. Every such request comes back as a 400 error, although the same call worked with a different opening.

The culprit is the final space. That opening text is a prefill: an `assistant` message placed last in `messages`, which Claude continues. Claude 4.5 and earlier models accept a prefill as long as the model isn't retired on the platform in use, but the Claude API rejects one that ends with whitespace. Ending on a visible character fixes the request:

```python
{"role": "assistant", "content": "The answer is ("}
```

Claude Opus 4.5 (`claude-opus-4-5-20251101`) is deprecated on Anthropic-operated platforms, and its recommended replacement doesn't accept a prefill at all.